Suppose only some teams should be able to start new vulnerability scanning projects, while a central security team needs to see, triage, or manage every project in the organization. Claude Security, in beta for Enterprise plans, supports this split through role-based access control (RBAC). An admin chooses which roles may create projects and which get view, triage, or manage rights over all of them, and does so by configuring the capabilities in custom roles.